**Priority `now` messages and `detachedToolCall`**

A priority `now` message sent by a person changed behavior in version 0.3.286 of the Claude Agent SDK for TypeScript. Instead of stopping the running turn, it began joining that turn and moving running shell commands, agents and MCP calls to the background. Version 0.3.287 covered the web tools: a WebFetch or WebSearch call that steps aside for such a message returns this `tool_use_result`, and the actual result follows in a later turn.

```ts
{ detachedToolCall: true }
```